# Exercises: signal or noise in Claude benchmark results?

Each exercise quotes a result that Anthropic measured. Decide what it supports before reading the answer.

**Exercise 1.** Claude Opus 5.5 at `medium`, its default effort, solved 75.6% of internal repository tasks with a 64,000-token output cap (a per-turn token limit) and 68.9% with a 128,000-token cap. Did the higher cap reduce accuracy?

*Answer:* The cap does not explain it. Both figures are single runs, and neither cap cut off an attempt. The 16,384-token setting, where the model solved 57.6%, is the one at which the cap did end attempts.

**Exercise 2.** A colleague wants to place Anthropic's Chartography scores beside the public leaderboard. Is that valid?

*Answer:* It is not. Chartography is Surge AI's 100-question chart-reading benchmark. Anthropic ran it on Claude Managed Agents with tools, and Claude Sonnet 4.6 graded in place of the reference judge. The scores compare only with each other. They do not compare with the leaderboard or with the Claude Opus 5.5 system card, which uses a different grader and `max` effort.

**Exercise 3.** On Chartography, a low-effort Claude Opus 5 executor (the model doing the task) consulted a Claude Fable 5.1 advisor on 88% of tasks and scored 65.0. Fable 5.1 alone at `medium` scored 67.5. Which configuration won?

*Answer:* The scores match within noise, since run-to-run spreads reached 10 points. Cost separates them. The pairing came to $0.47 USD a chart, about 1.8 times the cost of Fable 5.1 alone. An advisor that is consulted on most tasks costs more than running that stronger model directly.